"I've never written a line of code, and I haven't even opened one of these tools yet." A high school history teacher said this when a colleague suggested learning how generative AI behaves before the new term. He assumed any such training would be for engineers.

He can start the Claude Academy course "AI capabilities and limitations" right away. It has no prerequisites and assumes no technical background and no prior experience with AI tools. The intended audience is anyone who uses, or is about to start using, generative AI in work or study and wants to know why it behaves the way it does. Educators, students, knowledge workers and team leads are all included, because the properties the course describes don't change across use cases.